**Changing sandbox paths without starting over**

Partway through a Claude Code session, a developer may find that sandboxed commands need to write to a directory such as `/tmp/build`. The current session can take the new path, because Claude Code applies list edits to the session that is running. The lists with this behavior are the path arrays under `sandbox.filesystem`, where `allowWrite` is the one that grants write access.